A team with many scattered research observations can reach its key themes by sorting them together. Every observation, quote or data point goes on its own note, similar notes are gathered into clusters, and each cluster gets a descriptive name. Where patterns show up, clusters are arranged into higher-level groups, and the themes are then read from the clusters and how they relate. This five-step collaborative method is affinity mapping, and Anthropic's synthesize-research skill, part of the product-management plugin in the anthropics/knowledge-work-plugins repository on GitHub, lays it out for user research.